**Q: Our reviewers answer the agent roughly every 45 minutes. On Claude Fable 5.1 or Claude Fable 5.2, which prompt cache setting should I start from?**

Start from the 1-hour cache. With 45-minute pauses between turns, it was the cheapest setting on both models in Anthropic's triage measurements. Cost per 5-issue session, in USD:

| Model | 5-minute | 1-hour | Keep-alive |
| --- | --- | --- | --- |
| Claude Fable 5.1 | $1.68 | $0.59 | $0.71 |
| Claude Fable 5.2 | $1.43 | $0.53 | $0.65 |

Keep-alive here is the 5-minute cache refreshed by `max_tokens: 0` requests on the unchanged prefix. Its figures leave out the sessions that lost keep-alive requests, and the 1-hour cache was still cheaper.